Caution buildup happens when cautious instructions from past sessions collect in an agent's memory, notes and instruction files. Claude Fable 5.2 may follow those instructions closely and ask for approval it doesn't need. In early testing, Anthropic saw this mostly when several agents worked together. The remedy is to remove outdated instructions from the agent's context, while keeping your own confirmation step for risky or irreversible actions.